A cloud administrator had spent weeks deciding who could do what in his company's AWS environment and which tools its agents could call. When developers asked to reach those agents from Claude Code, his first question was whether his rules would still apply.

The marketplace listing for the AWS Agents for DevSecOps plugin addresses this directly. According to the listing, the plugin "connects to your existing Agent Spaces and respects all configured IAM policies, tool allowlists, and integration settings." IAM policies define access permissions in AWS, and a tool allowlist names the tools that are permitted.

By the listing's account, then, the plugin works with the Agent Spaces already in place, and the administrator's configured policies, allowlists and integration settings continue to hold. Each developer installs the plugin and configures AWS credentials before sending prompts to AWS Ops Agent or AWS Security Agent.